The `budget` argument of `anthropic_beta_deployment` in the Anthropic Terraform provider, which sets a per-session spend ceiling, has a precondition: the deployment agent's model must have a public list price. Without one, the request is rejected. A multiagent roster is re-validated in full each time the deployment fires and copies the cap onto a session, and that check fails closed in the same way.